**Can a full store still be corrected?**

Yes. Fixing the wording of an existing entry, or reading it, works normally in a Claude Managed Agents memory store (beta) that has no room left. What stops is growth, by either route: the agent's file writes to unmapped paths fail, and so do direct create requests, whether sent as `POST /v1/memory_stores/{memory_store_id}/memories` or through the CLI's `ant beta:memory-stores:memories create`. This pattern of working edits and failing additions is how a store behaves at its 10,000-memory limit.